Deciding for yourself when a Claude agent's context gets compacted requires the beta `compact-2026-09-04` in place of `compact-2026-01-12`. It also requires a recent enough SDK for the tool runner (beta), which drives the tool-calling loop. TypeScript users on `@anthropic-ai/sdk` 0.127.0 or later call `compactBeforeNextTurn()`, and Python users on `anthropic` 1.7.0 or later call `compact_before_next_turn()`.